A person's financial circumstances, investment objectives, risk tolerance, tax status and other personal characteristics are not something Anthropic considers when generating outputs, the company states. It likewise disclaims making investment decisions, acting for clients or users, and monitoring accounts, portfolios, holdings, customers or market activity. Discretion or authority over accounts or transactions, facilitating or executing transactions, and ongoing portfolio management or advisory services are disclaimed too. All of these statements are part of the disclosure for the Claude for Financial Advisors plugin.